Three internal servers at a bicycle manufacturer, for parts, warranty claims and dealer orders, now sit behind one connection to claude.ai. The engineer wonders whether a single address covers all three and what to hand to the administrator.

With an MCP tunnel in Claude Enterprise, each MCP server needs one custom connector, so this setup needs three. A connector's URL joins the route name (the name given to the server under `routes` in the proxy config), the tunnel domain from the tunnel's page, and the server's path. A route named `docs` gives this URL:

```text
https://docs.abc123.tunnel.anthropic.com/mcp
```

A route named `parts` whose server answers at `/mcp` follows the same pattern: `https://parts.abc123.tunnel.anthropic.com/mcp`. If the company later deploys another install of the existing tunnel, it skips each server that already has a connector.